Dmitri, an IT administrator at a logistics firm, is writing an offboarding checklist. He once closed his personal Claude Free account by clicking his initials in the lower left corner, selecting "Settings," then "Account," then "Delete Account." He plans to paste those steps into the checklist for the company's Claude for Work seats and its Anthropic API usage.

Those steps describe Anthropic's consumer products: Claude Free, Pro and Max, and Claude Code when it is used with an account on one of those plans. Commercial products such as Claude for Work and the Anthropic API are covered by separate guidance from Anthropic, which is what Dmitri's checklist should follow.

The consumer procedure remains right for a colleague closing a personal account. On Pro or Max, that colleague cancels the subscription and waits for it to lapse first, and the deletion is permanent.